Claude Code channels, the MCP servers that push events into a running session, are in research preview and come with several requirements. You must authenticate with Anthropic, either through claude.ai or with a Console API key. Amazon Bedrock, Google Cloud's Agent Platform and Microsoft Foundry do not offer channels. In Team and Enterprise organizations, channels have to be explicitly enabled before they can be used. Feature-flag fetching also has to stay on.